Developers using the C# or Go SDK for the Claude API see capitalized names when they check which Anthropic programs apply to an end customer's user profile. After retrieving the profile, they read `Programs`, and within it one entry per program, such as `Cyber` or `Efs` (Enterprise Frontier Safeguards). These are the C# and Go spellings of the keys `cyber` and `efs` and of the field that holds them, `programs`.